The contact-actions skill of the Common Room plugin, in Anthropic's knowledge-work-plugins repository, pairs three permission-related failures with fixes for Claude to report after a run. For "Action category not allowed", a workspace admin allows the category. For "Sender not allowed", the fix is to pick another sender that the seller may use. For "Permission denied", the seller needs export permission from an admin.